**Is the compaction model list on Claude Platform on AWS a mirror of the Claude API's? I'm asking about the variant that leaves recent turns unsummarized.**

It matches apart from the Mythos models. For keep-tail compaction, a Messages API beta enabled with `compact-2026-09-04`, the Claude API lists 18 models. Claude Platform on AWS omits four of them: Claude Mythos 5.2, Claude Mythos 5.1, Claude Mythos 5 and Claude Mythos Preview. These 14 remain:

- Claude Fable 5.2, 5.1 and 5
- Claude Opus 5.6, 5.5, 5, 4.8, 4.7 and 4.6
- Claude Sonnet 5.6, 5.5, 5 and 4.6
- Claude Haiku 5.5

Amazon Bedrock and Amazon Bedrock (bedrock-runtime) are separate platforms with their own lists, and each of those does include two Mythos versions.